**In what order does the SRE agent gain capabilities in "Ship Your First Managed Agent"?**

The workshop, found in `ship-your-first-managed-agent/` of anthropics/cwc-workshops, adds them in four stages to the SRE Agent panel of a Streamlit on-call dashboard:

1. A single agent with a runbook Skill and custom tools.
2. Multiagent, in which an incident commander has one investigator thread per page.
3. Memory stores, holding the team history plus the agent's own notebook.
4. File output, in the form of a postmortem PDF that you download.

Claude Code writes `agent.py` part by part through these stages while the participant handles the judgment calls.